A platform engineer at an insurance-claims software firm has been asked for a checklist of the work needed to bring safeguards with company-owned storage to their Claude workloads. She has a blank ticket and no idea of the order.

On Claude Platform, Enterprise Frontier Safeguards (EFS, in beta) is configured in the Claude Console, and the work comes in five parts:

1. Get access.
2. Add cloud resources, meaning storage buckets and encryption keys.
3. Turn EFS on for a workspace.
4. Set a policy for new workspaces, which is optional.
5. Check the setup.

Her ticket should open with a planning step ahead of all five, because some choices can't be reversed. Attaching a customer-managed key, for instance, is permanent.